Marguerite builds monitoring tools for a newsroom's article-tagging service. To debug it, she has been sending duplicate requests to Claude with a separate HTTP library, only so that she can see what came back before the Anthropic Python SDK parsed it.

The SDK's client offers this itself, and the capability arrived in three steps. Version 0.6.0 (2023-11-08) added access to raw response objects, meaning the HTTP response itself rather than only the parsed result. Version 0.10.0 (2024-01-18) added support for streaming raw responses, so that such a response can be read as it arrives. Version 0.13.0 (2024-01-30) added support for parsing custom response types. Marguerite picks her minimum version by need: 0.6.0 is enough for inspecting a raw response, 0.10.0 for streaming one, and 0.13.0 covers all three, which lets her drop the duplicate requests.